Kenji localizes video games and has a Python agent that rewrites translation files. His largest file is 600 KB of plain text, so he ruled out size when a sweeping rewrite ended with an error about a message exceeding a maximum buffer size.

Size is the cause. The Python Agent SDK raises `CLIJSONDecodeError` when one message from Claude Code is longer than `max_buffer_size`, which defaults to 1,048,576 characters. Messages from the Edit and Write tools can reach that limit on a text file well under 1 MB, depending on how much of the file changes. The file's size on disk therefore doesn't tell Kenji whether he is safe.

He sets a larger limit in `ClaudeAgentOptions`:

```python
options = ClaudeAgentOptions(max_buffer_size=64 * 1024 * 1024)
```

The tool call whose message was too long may already have changed the file, and such a change stays in place.